A museum's exhibits team builds a shared tracker with Claude, and its manager wants floor staff to update entries and leave notes without building or reshaping trackers of their own. On a Claude Enterprise plan, this is a job for custom roles, the permission sets that control feature access for members whose role is set to "Custom."

The relevant capability is Artifacts. It lets members create and publish artifacts from Claude Code and Cowork and share artifacts within the organization. In Organization settings > Roles, an Owner can grant Artifacts in the exhibits team's role and leave it off in every role the floor staff hold. Those staff can still open artifacts shared with them, comment on them, and change their data, up to Contributor access. They can't create, edit, publish, or share artifacts.